**Q: "By reference" and "by value" both seem to add a tool later. What's the rule of thumb for picking one?**

Ask when you learned about the tool. Under the Claude API beta `inline-tools-2026-09-15`, a tool you already know at the first request goes into `tools` with `defer_loading: true`, and you show it later by reference. A tool that is new, or whose description or schema has changed, is defined by value: an appended `role: "system"` message carries a `tool_addition` block with the full definition. There is one exception during the beta. The computer use and browser use tools cannot be defined in a message, so declare them in `tools` and add them by reference when you need them.